**`url_sources` and `content_too_large` for web fetch**

`url_sources` was added in two places in the Anthropic Python SDK: on the web fetch tool in version 1.6.0 (2026-09-15), and on the Managed Agents `web_fetch` tool config in version 1.12.0 (2026-10-07). `content_too_large` is an error code of the `web_fetch` tool, and it arrived earlier than either, in version 1.5.0 (2026-09-10).